**We operate self-hosted Claude Managed Agents on Kubernetes in one place and Docker Compose in another. How does pulling server logs differ between the two?**

Kubernetes selects the servers by label. This prints the tail end of each server's log:

```bash
kubectl -n cma-server logs -l anthropic.com/role=server --prefix --tail=20
```

If you're hunting for a particular message and need the complete server log, replace `--tail=20` with `--tail=-1`.

Docker Compose takes a single command, run from the Compose directory, meaning the one that contains `docker-compose.yml`:

```bash
docker compose logs migrate cma-server
```

That output holds two logs: the server log and the migration log, which covers the database schema change that runs before the servers start. The Kubernetes command above shows only server output, since the migration log there comes from a separate command.